A managed-services engineer has drafted several separate rules for a client's Claude for Office add-in, two of which switch different features off for everyone. He wants to know how the pieces fit together, whether he can shorten them, and where the result goes.

The `access_policies` value is one JSON array of statements, combined as needed. A statement's `action` also accepts an array, which applies that statement to several actions, so his two blanket rules on attaching files and authoring skills become one:

```json
[
  { "effect": "deny", "action": "addin.access", "resource": { ... } },
  { "effect": "deny", "action": ["file.upload", "skills.authoring"] }
]
```

The finished JSON is handed to the manifest command of the claude-for-msft-365-install plugin, `/claude-for-msft-365-install:manifest`, as one more key. That command generates the customized add-in manifest XML.